An architecture firm's IT administrator mirrors departments into its Claude Enterprise (claude.ai) organization by hand, and tracks spending caps in a spreadsheet. He would like a sync service to do both.

Claude Enterprise organizations can call the members and invites endpoints and usage and cost analytics. They also have Enterprise-only endpoints: groups and group members (read and write), custom-role reads, spend limits, and the Claude Enterprise Analytics API. Group writes cover the department sync, and spend limits replace the spreadsheet. For custom roles, the service can read them.

Every one of these calls uses a scoped key that the primary owner creates in claude.ai with the matching scopes; custom-role reads use `read:members`. Current SDK releases expose the endpoints under `client.beta.organization`, with accessors such as `.rbac_groups`, `.rbac_roles`, `.spend_limits` and `.analytics`.